Users assume the agent has hung because nothing appears through a long series of tool calls. Or the team changed models, say to `claude-sonnet-5-6`, and the remarks that once appeared as text between calls are gone. Either complaint about an app on the Claude Messages API points to the same feature: progress updates, short notes on findings and next steps. Their display setting is in beta, so each request carries `thinking-display-updates-2026-08-18` along with `thinking.display` set to `"updates"`.